**Troubleshooting: a Claude API stream parser loses text or stops on an overload**

The explanations below follow reference answers in the evaluation set of the Claude Cookbook guide on retrieval augmented generation (RAG), published July 2, 2024. They describe Claude API streaming as it was documented then.

**Symptom: the parser looks for `text` at the top of a text delta event and finds nothing.**
A text delta event carries a piece of generated text. Its two required top-level fields are `index` and `delta`, and the `type` and `text` values for the fragment sit one level down, inside `delta`. The relevant part of the event, with illustrative values, looks like this:

```json
{
  "index": 0,
  "delta": { "type": "text_delta", "text": "Hello" }
}
```

Validate `index` and `delta` first, then read the text from within `delta`. Naming `type` and `text` as the two required fields of the event is a mistake.

**Symptom: code written for Text Completions streaming mishandles a Messages API stream.**
A streamed Messages response can hold several content blocks, and those blocks can be of different types. That structure makes Messages streaming more complex than Text Completions streaming. A handler that assumes a single block of text needs to be reworked to allow for multiple blocks of varying types.

**Symptom: the stream delivers an `overloaded_error` event, and the application's error handling only checks HTTP status codes.**
In a non-streaming context, this condition would normally correspond to HTTP status code 529. An application that already has a branch for 529 on non-streaming calls can route the `overloaded_error` stream event to that same branch.